**What a `Get*` wildcard can actually pull down**

*My understanding is that `Get*` on Claude Platform on AWS returns descriptions of things, and that downloading needs something stronger. Correct?*

That understanding is wrong for three AWS IAM actions, each of which authorizes content download along with metadata:

```text
GetFile            GET /v1/files/{id}/content
GetBatchInference  GET /v1/messages/batches/{id}/results
GetSkill           GET /v1/skills/{id}/versions/{version}/content
```

A principal with read-only access can therefore retrieve file bytes and message batch results, not just list them. The `Get*` wildcards in the managed policies `AnthropicReadOnlyAccess`, `AnthropicInferenceAccess` and `AnthropicLimitedAccess` include `GetBatchInference`. The collection routes have their own actions: `ListFiles` for `GET /v1/files`, `ListBatchInferences` for `GET /v1/messages/batches` and `ListSkills` for `GET /v1/skills`.